An SRE at a streaming startup runs a gRPC collector that only accepts clients holding a certificate, and she wants Claude Code's metrics to present a different certificate than its logs.

Claude Code's OTLP exporter handles this with mTLS (mutual TLS) variables specific to `grpc`. `OTEL_EXPORTER_OTLP_CLIENT_KEY` and `OTEL_EXPORTER_OTLP_CLIENT_CERTIFICATE` supply the client key and certificate, while `OTEL_EXPORTER_OTLP_CERTIFICATE` trusts the collector's CA. Per-signal variants such as `OTEL_EXPORTER_OTLP_METRICS_CLIENT_KEY` let her use a separate certificate for one signal.

```bash
export OTEL_EXPORTER_OTLP_PROTOCOL=grpc
export OTEL_EXPORTER_OTLP_CLIENT_KEY=/path/to/client.key
export OTEL_EXPORTER_OTLP_CLIENT_CERTIFICATE=/path/to/client.crt
export OTEL_EXPORTER_OTLP_CERTIFICATE=/path/to/ca.pem
```

If her sessions exported to the Enterprise Admin Console's collector, Claude Code would ignore all of these gRPC variables. That collector uses `CLAUDE_CODE_CLIENT_CERT`, `CLAUDE_CODE_CLIENT_KEY`, and `NODE_EXTRA_CA_CERTS`.